A string that starts with `marketplace_`, such as `marketplace_01HxQ3v9KpZ2mTn8RwLc4Ys7`, is the ID of a plugin marketplace in the Claude API's Plugins API, which only Claude Enterprise organizations can use. To fetch that marketplace, the ID goes at the end of the URL path in `GET /v1/organizations/plugin_marketplaces/{marketplace_id}`. The Get Plugin Marketplace endpoint calls this path parameter `marketplace_id`.